Research answers that arrive in 47% less time and at 60% lower cost on the typical task came with weaker rubric scores in Anthropic's DRACO deep research runs. One Claude Opus 5.5 agent at `medium` effort on the Claude API lost 4.1 points on the 0-to-100 scale (95% interval: 2.9 to 5.2 lower), while spending an average of $0.44 USD per task instead of $1.13 USD. The cause was the elapsed-time technique, a sentence saying time matters plus a running clock of seconds, and the lost score makes it a tradeoff rather than a free saving.